**A `project_tag_key` object has six fields. Which ones will my Claude Enterprise tagging code actually use afterward?**

Three of them, each for a different task in the project tags beta. A tag key is a reporting category, and the Admin API lists it as a `project_tag_key` object.

- `key` is the name, such as `cost_code`. Send it when you set or remove a project's tags.
- `id` is the identifier, such as `tkey_011CApj74oBi3YEPAowfXi4W`. Send it when you add a value to the tag key's list.
- `allow_any_value` tells you which values a project can take: `false` allows only those on the tag key's list, and `true` allows any valid value except archived values.

Keep both `key` and `id`, since the tasks call for different ones.